Lawtern is a plugin listed in the Claude marketplace for working with Polish and European Union law. Its listing says that it supplies "zweryfikowane źródła prawa polskiego i UE", meaning verified sources of Polish and EU law: legislation, case law, decisions, registers and calculators. These are delivered through the Lawtern MCP connector. The listing also carries a caveat: answers produced with Lawtern are informational and do not constitute legal advice.